**Why does `m.capabilities["image_input"]` throw a `TypeError`? I thought capabilities was a plain dict in the Anthropic Python SDK.**

It isn't a dict. Every field on a model object from the Claude Models API is a typed attribute in the Anthropic Python SDK, and that includes `capabilities`, so bracket access raises `TypeError`. Use dots instead:

```python
m = client.models.retrieve("claude-opus-4-8")
if caps := m.capabilities:
    caps.image_input.supported
```

While you convert the code, allow for missing values too. The `capabilities` field itself can be `None`, which the `if` above handles, and some entries inside it can also be `None`, for example `context_management.compact_20260112`. Test such an entry before reading anything further from it.